A new group of students arrives at an immigration clinic, and the professor knows they would normally need weeks to learn procedures, tools and practice-area basics. The Claude for Law School Clinics plugin addresses this turnover with `/ramp`, an interactive onboarding command. It reads the clinic handbook the professor uploaded at setup and teaches it, using low-stakes practice exercises (a fake intake, a practice draft, a research roadmap) before a student touches a real case. For something to hand out on day one, the professor can use:

```
/ramp --card
```

This generates a one-page student reference card covering commands, what Claude can and can't help with, and verification habits. At the other end of the term, the semester-handoff skill mirrors `/ramp` by producing offboarding memos for the next cohort.